In a big codebase, telling Claude the package or folder where the interface components live helps it find the right ones. Being explicit about specific pieces helps too: a prompt can say "use the ProductCard component" or ask Claude to "follow the same layout as the settings page". These two habits steer Claude Design toward the correct real components, and they apply equally with a design system or when working from Claude Code.